**Q: I've kept books for years, and my sense is that paying the same invoice twice is the costliest payables mistake. Does Anthropic's Small Business plugin see it the same way?**

It does. The plugin's ap-processor skill calls duplicate payment the most expensive thing that goes wrong in accounts payable, and it adds that the error is quiet, because the vendor rarely calls to say it was overpaid. The skill's example shows how it happens. An invoice arrives by email as a PDF and is staged as a bill, meaning entered in the books for later payment. The same invoice later shows up as a line on the vendor's statement, and because that line carries a different reference, it is staged as a second bill. Both then get paid.